After turning on prompt caching, the developer of a hotel concierge chatbot rereads what every Claude API call still carries: banquet menus, conference room layouts and spa price lists, all sent along when a guest only asks about checkout time.

For a long prompt that is read again on each call, the Claude API latency work has two steps in order. Prompt caching comes first, with static content at the top. Cutting input tokens comes second: trim what the task doesn't use, or defer it. Here, material that guest questions never draw on is removed, and the banquet and conference details are held back from calls that don't use them.

Trimming changes what the model sees, so it counts as a win only when the project's eval shows quality held and a measurement, timed beside the current setup in the same run, shows the wait fell.